**Decision guide: one message, a token count, a batch or an error type in the Anthropic Python SDK**

Start from what the code needs, then pick the matching name. In each answer, `client` is an Anthropic Python SDK client instance and `params` holds the request arguments.

**Does the code need a message back?** Choose `client.messages.create(**params)`. The request goes out as POST /v1/messages, and the method returns a `Message`.

**Is a token count the goal?** Choose `client.messages.count_tokens(**params)`. It targets POST /v1/messages/count_tokens, and the object returned is a `MessageTokensCount`, which is a different type from `Message`.

**Should the work go in as a message batch?** Move one level down, to `client.messages.batches`. Its `create(**params)` method uses POST /v1/messages/batches and returns a `MessageBatch`. The method name matches the one on `client.messages`, but the endpoint and the return type differ.

```python
message = client.messages.create(**message_params)      # Message
batch = client.messages.batches.create(**batch_params)  # MessageBatch
```

**Are you looking for an existing batch?** With an ID in hand, `client.messages.batches.retrieve(message_batch_id)` calls GET /v1/messages/batches/{message_batch_id} and returns that `MessageBatch`. Without one, `client.messages.batches.list(**params)` calls GET /v1/messages/batches and returns `SyncPage[MessageBatch]`.

**Do you need a shared error type?** Import it from `anthropic.types`. For general use, that module has `ErrorResponse`, `ErrorObject`, `ErrorType`, `ErrorDetails` and `APIErrorObject`. For a single category, it has `InvalidRequestError`, `AuthenticationError`, `PermissionError`, `NotFoundError`, `BillingError`, `RateLimitError`, `OverloadedError` and `GatewayTimeoutError`, each matched by an `...ErrorObject` type such as `OverloadedErrorObject`.